**Q: We just want the simple ID-and-secret setup for our MCP integration. How does the token request look, and is there a catch?**

The OAuth Client Credentials extension for the Model Context Protocol (MCP) supports this for simpler deployments. Your client sends `POST /token` directly to the authorization server's token endpoint:

```
grant_type=client_credentials
client_id + client_secret
resource=<MCP server URI>
```

The response contains an `access_token`, which the client uses as a Bearer token in MCP requests.

The catch is the secret itself. A client secret is a long-lived credential that grants access without user interaction. If it leaks, an attacker can silently authenticate as your application until you rotate the secret. Signed JWT assertions, the extension's other format, are preferred when possible because they are short-lived.